**One GPU or many: comparing ways to run Binder Gauntlet**

The Binder Gauntlet guide in `anthropics/life-sciences` covers designing de novo miniprotein binders on a single GPU machine and on several GPUs. The settings in both cases live in `TOOLS.md`, the file that tells Claude how to call each tool.

| | Single GPU | Several GPUs or a cluster |
|---|---|---|
| Arrangement | One machine is enough for the first run. | Generators and predictors run side by side, on one machine or as cluster jobs. |
| Symptom the guide lists | Memory runs out or work slows. | On a cluster, jobs stay Pending. |
| Likely cause | Several tools are loaded at once, or batch sizes suit a larger card. | No GPU node is free, the pool needs a node selector or toleration, or the GPU resource has a different name. |
| Remedy | Record the GPU's memory in `TOOLS.md` and run one tool per run, batching within it. | Read the pending pod's Events lines and correct the Kubernetes block of `TOOLS.md`. |

Small cards get one further adjustment: the largest predictor leaves the in-session screen and serves only for the held-out check. Cluster users can find more cases in `cluster/README.md`, among them image pull errors, volume access modes and OOMKilled.

Scaling out is possible because the steps are independent, and only the budget sentence in the design brief has to change. Selectivity work adds to the load. Refolding every shortlisted candidate against a counter-target (a close homologue the binder must avoid) and against the orthologues that animal models need costs roughly one screen's worth of jobs per extra chain.

The guide says that a day of session time with interface redesign evens out the scores. It cautions that only experiments can show whether this gives better binders, so the checks matter more as the search strengthens.